Your connection string tells you what to name the test database and which role owns it when you check a self-hosted Claude Managed Agents backup on Kubernetes. The server values file holds that string in `migrate.database.url` or, where that setting is absent, in `database.url`. Suppose it names a database `agents` and a role `agents_app`. A database administrator then connects to the `postgres` database and creates `agents_restored`, owned by `agents_app`. The general form of the statement is:

```sql
CREATE DATABASE <database>_restored OWNER <role>;
```